**Minimum fields for an MCP `ResourceLink`**

*What's the smallest valid resource link in MCP, and what extras can I attach?*

Under the Model Context Protocol 2026-07-28 schema, a `ResourceLink` must have three fields: `type: "resource_link"`, `name` and `uri`. Everything else is optional: `icons`, `title`, `description`, `mimeType`, `annotations`, `size` and `_meta`. Apart from `type`, every one of these fields is inherited from the `Resource` type.

This link to a Rust file adds two optional fields, a description and a MIME type:

```json
{
  "type": "resource_link",
  "uri": "file:///project/src/main.rs",
  "name": "main.rs",
  "description": "Primary application entry point",
  "mimeType": "text/x-rust"
}
```

Removing `description` and `mimeType` from that example leaves the minimal form, which is still valid.